To keep `sandbox.filesystem.denyRead` and `Read` deny rules in force for Claude Code's sandboxed commands, an administrator has to stop developers from overriding them with `sandbox.filesystem.allowRead`. The Enterprise Admin Console has no way to set the key that does this, so the change goes into the computer's managed settings, where `sandbox.filesystem.allowManagedReadPathsOnly` gets the value `true`. Organizations that use **Block reads outside working directories** should leave the key unset, since with it that setting doesn't reach sandboxed commands.